An e-book indexing service draws chat-style bubbles for the messages passing between its lead agent and the chapter agents. Half the bubbles have no name on them, because the renderer looks for the same field on every message.

Claude Managed Agents (beta) has two cross-thread message events in a multiagent session. Both put the message body in `content`, but they identify the other party with different fields:

| Event | Other thread | Other agent |
|---|---|---|
| `agent.thread_message_sent` | `to_session_thread_id` | `to_agent_name` |
| `agent.thread_message_received` | `from_session_thread_id` | `from_agent_name` |

The renderer should pick `to_` fields for a sent event, which name the destination, and `from_` fields for a received event, which name the origin. "Sent" and "received" are relative to the thread whose stream delivers the event, so the near side of each bubble is the coordinator only on the primary stream.